Canceling a memory-curation job, starting a session with its output, and deleting an unwanted output store are three different calls in Claude Managed Agents, and no single beta header is assigned to all three. The SDK chooses correctly per call, so this Python line names no header:

```python
client.beta.dreams.cancel(dream.id)
```

Deleting the store is a memory store call, which uses `agent-memory-2026-07-22`. Starting the session uses `managed-agents-2026-04-01`. The cancel request goes to a dream endpoint, part of the research preview dreams feature, and needs `dreaming-2026-04-21`.